The head of an advisory practice finds that her team's client meetings often finish with a friendly goodbye and no record of who does what by when. She wants a standard for closing and follow-up.

The `client-review` skill, part of the `meeting-prep-agent` plugin in Anthropic's `anthropics/financial-services` GitHub repository, guides Claude in preparing such meetings, and its notes set three expectations. On the ending, it says: "Always end with clear action items and next steps with dates". On the record, the meeting notes should be documented along with any changes to the IPS, the Investment Policy Statement that holds a client's target allocation, risk tolerance and constraints. On materials, all of them must comply with firm policies and regulatory requirements.

The repository's README places responsibility for verifying outputs, and for compliance with applicable laws and regulations, on the user.